# Incident review: resumes that failed after a storage change

**Summary.** A report service calls the Claude API with `claude-sonnet-5-5` and the Resumable Messages beta (header `resumption-2026-10-08`). After a `max_tokens` stop, it resends the request with the appended blocks and the resumption token that the response returned. Following a deploy, some of these resuming requests returned `resumption_request_changed`.

**Cause.** The deploy moved saved requests into a database that reordered JSON keys. The tool definitions meant the same thing as before, but the keys inside `tools` came back in a new sequence. Resumable Messages requires the keys in `tools` and in `output_config` to keep their original order, and some JSON libraries and databases don't preserve it.

**What we ruled out.** The same deploy raised `max_tokens` and switched `stream` on. Both edits are permitted. Besides the appended blocks and the token, a resuming request may alter only:

- `max_tokens`, `stream`, `server_timeout_minutes`, `service_tier` and `thread`
- `cache_control`, though not its top-level value on a thread continue request
- the `thinking.block_binding` setting
- authorization tokens in `mcp_servers`

All remaining fields, the beta headers, the user profile and the complete blocks have to match. The latest `container` ID is an exception, and so are the changes allowed when Resumable Messages is combined with other features or with refusals and fallback.

**A related risk.** A field on the permitted list can still trigger the same error. Editing something like `thinking.block_binding` can alter which blocks Claude sees. When that happens and the token came from a `max_tokens` or server timeout stop, the result is `resumption_request_changed`.

**Action.** The service now saves `tools` and `output_config` in a form that retains key order.